**What a Go program can do with organization API keys**

With the Anthropic Go SDK (anthropic-sdk-go), an organization's API keys can be fetched by ID, updated by ID and listed. Fetching is a GET and updating is a POST on /v1/organizations/api_keys/{api_key_id}, and each yields an `*anthropic.APIKey`. Listing is a GET on /v1/organizations/api_keys. A New or Delete method is absent from this group. The three that exist are `Get`, `Update` and `List` on `client.Organization.APIKeys`.

```go
// Signatures
client.Organization.APIKeys.Get(ctx context.Context, apiKeyID string) (*anthropic.APIKey, error)
client.Organization.APIKeys.Update(ctx context.Context, apiKeyID string, body anthropic.OrganizationAPIKeyUpdateParams) (*anthropic.APIKey, error)
client.Organization.APIKeys.List(ctx context.Context, query anthropic.OrganizationAPIKeyListParams) (*pagination.Page[anthropic.APIKey], error)
```